Each week, a support team lead at a software company posts the on-call schedule in the staff chat. She wants the post to carry a link people can open and a way for them to submit a response, and she wants to change or remove it later.

For RingCentral Team Chat, the `manage-adaptive-cards` skill in the RingCentral plugin for Claude covers this. It composes, posts, updates and deletes Team Chat Adaptive Cards for the authenticated user, meaning the person signed in. It works only within the supported contract: version 1.3, with `Action.OpenUrl` and `Action.Submit` as the only actions. Her plan needs to fit those limits. A version 1.3 card that uses `Action.OpenUrl` for the link and `Action.Submit` for the response stays inside them, while any other action type or version falls outside.